**Our company uses Claude through Google Cloud, and I've been asked to wire up the .NET side. What should I find out before choosing a package?**

Ask who manages the offering, Google or Anthropic, because the Anthropic C# SDK has a different NuGet package for each.

For Claude Models on Google Cloud (Google managed), install `Anthropic.Vertex`.

For Claude Models on Google Cloud (Anthropic managed), install `Anthropic.GoogleCloud` and use `AnthropicGoogleCloudClient`. This client is in beta. You set its workspace in one of two places: the `WorkspaceId` property on a `GoogleCloudClientOptions` value, which is optional, or the `ANTHROPIC_GOOGLE_CLOUD_WORKSPACE_ID` environment variable. If the Anthropic-managed offering is the answer, get the workspace ID at the same time and decide whether it belongs in the options value or in the environment.